After an MCP server restarted, Ingrid's support agent stopped hearing about new tickets. She looked for a call that would ask the server which subscriptions it still remembered.

The MCP Events Extension (SEP-3415, created 2026-10-05, status Final) puts that knowledge on the client. Clients hold the canonical subscription list and rebuild server state by resubscribing, so Ingrid's agent should keep its own list and subscribe again from it.

How long the server keeps anything depends on the delivery mode. Push (`events/stream`) is scoped to the connection. Poll (`events/poll`) is per request. For webhook (`events/subscribe`), durability is coupled to the TTL, or time to live, that the server grants.

The trade-off is the gap she noticed: there is no server-side "list all subscriptions" without enumeration per principal.